The `mail` settings on a self-hosted Claude Managed Agents server affect which flagged sessions risk detection ever emails about. Sessions that a daily check found while the server had no `mail` settings are never the subject of an email. Dismissed sessions follow their own rule: risk detection emails about a session that you dismissed only if a later review flags it again.